# Design note: why roles carry the load for the self-hosted Agent Proxy's cloud identity

Three controls stand between a session and Google Cloud when the self-hosted Agent Proxy adds tokens from its own identity. They differ in strength.

**Bundle limits.** The method and path limits of a Claude Tag bundle inspect only what a request shows. A batch or copy request can therefore touch other objects within the identity's reach.

**Blocks.** `SELF_HOSTED_AGENT_PROXY_BLOCK_DANGEROUS_CLOUD_CALLS` refuses calls that can expose secrets, cloud credentials, or the proxy's machine. It starts empty and blocks none of these calls until set. It covers secrets file entries with `identity: aws_credentials` or `identity: gcp_access_token`, and covers `gcp_id_token` entries only in part. Enabling any one block type refuses batch requests, and the `storage` type adds some Cloud Storage copies. With `storage` or `all`, S3 and Cloud Storage copies that use a different credential, such as a saved key, may fail as well. No other type reaches those credentials, so their own permissions must restrict them.

**Roles.** The blocks are best effort, which makes the identity's Google Cloud roles, or its AWS permissions, the actual limit. The design follows these rules:

- Data access is per bucket or dataset and never through admin roles. BigQuery Job User on a project is added only for sessions that run queries.
- Writable buckets have uniform bucket-level access and public access prevention turned on.
- The identity holds no Owner, Editor, role-granting, or key-creating role.
- It holds no Service Account User or Service Account Token Creator on itself, the orchestrator's service account, or their project, folder, or organization.
- The Token Creator grant required by a credential file's federation or impersonation remains, and sessions can't use the federated principal or source credentials behind it.